**`<repo>/.mcp.json` in self-hosted cloud sessions**

`<repo>/.mcp.json` defines project-scope MCP servers. Outside a project thread, once the file is committed, its servers are auto-approved in Claude Code cloud sessions. A session with several repositories loads at most one repository's file. On a self-hosted runner (public beta, Team and Enterprise plans) started with `--trust-workspace false`, sessions skip these servers unless settings that the repository doesn't commit approve them, such as `enabledMcpjsonServers` in the host's `~/.claude/settings.json`; this requires Claude Code v2.1.319 or later.